**Requirements: a mobile companion app for a chat service using Sign in with Claude**

The product has a chatbot, a mobile app and an internal CLI. Sign in with Claude is a beta service. The mobile app is a confidential client, and it doesn't hold the client assertion, the JWT that authenticates token requests.

**R1.** The chatbot never starts a sign-in, because the callback that carries the code can't reach the device that began it.

**R2.** No web page starts a sign-in after identifying a chatbot's or app's user through something a person can forward. A token in the page's URL and a code issued by the chatbot or app both count.

**R3.** The mobile app places its authorization values in the URL, because a pushed authorization request needs the client assertion.

**R4.** Once the app has checked `state` and `iss`, it sends the code, code verifier, `nonce` and redirect URI to the back end, which exchanges the code, validates the ID token and creates or links the account. The session comes back in the response body, not in a cookie.

**R5.** If a later release opens our own login page instead, that page acts as the app's OAuth server under RFC 8252. The app supplies its own `state` and code challenge. The page returns only a single-use code, by redirect to a registered URI that the app receives on the device, matched exactly except for a local URI's port. An HTTPS URI that opens in a browser discards the code and redirects to an error page. The app verifies `state` and redeems the code with its verifier.

**R6.** On either route, no screen accepts a pasted callback URL or callback code. CLI users on SSH forward the local redirect URI's port.